Lena has pasted her secret credential into six different scripts that call Claude, and each time she replaces it she must edit all six files.

The Anthropic client offers a simpler route. As recorded in the evaluation output of the Claude Cookbook's retrieval augmented generation guide (July 2, 2024), an Anthropic API key can be specified in two ways. The first is to pass it through the `api_key` parameter when creating the client. The second is to set the `ANTHROPIC_API_KEY` environment variable, which the client uses by default when no key is passed. One of the answers graded correct there illustrated this with both Python and TypeScript examples.

For Lena, the second method fits. She sets `ANTHROPIC_API_KEY` in the environment where the scripts run and removes the pasted value from each client. A script that needs a different key can still pass `api_key` explicitly.